Dr. Okafor's lab wants its analysis agent to find the group's code and data files already in place at the start of every run, to use stored logins, and to carry labels showing which project owns it. A graduate student asks how much of each is allowed.

The `anthropic_beta_deployment` resource in the Anthropic Terraform provider, which binds an agent to what it needs to run autonomously, has four optional arguments for this. `resources` mounts items such as repositories or files into each session's container, up to 500. `vault_ids` lists vaults of stored credentials that the agent can use during sessions, up to 50. `metadata` holds arbitrary key-value strings, with at most 16 pairs, keys up to 64 characters and values up to 512 characters. `description` says what the deployment does.

```terraform
description = "Nightly analysis run"
metadata    = { project = "survey" }
```

These values are samples.